**Q: Am I right that the CLAUDE.md at the top of my project stays with Claude Code for the whole session, even after the conversation gets compacted?**

A: Yes. A root CLAUDE.md is a markdown file at the project root, kept in a shared repository, saved locally for your personal project-specific preferences, or both. Claude Code loads it at session start, reads it once and caches it for the session. After compaction, the cache is cleared and the file is re-read.

Anthropic lists build commands, directory layout, monorepo structure, coding conventions and team norms as a natural fit. The price is a high context cost, because every line costs tokens whether it is relevant or not.